**Is top-level `search_result` content useful once I have a search tool?**

*We already return results through a custom tool. I figured putting them straight into the user message was only a beginner shortcut.*

Two jobs still suit it well in the Claude Messages API. The first is batch processing: when you have several search results to handle at once, put them all in the user message next to a `text` question. The second is testing. Because you choose the exact passages, you can check how a model such as `claude-opus-5-6` cites known content and compare the returned `source`, `title` and `cited_text` with what you sent. Enable citations on every block for such a test, since they are off by default and mixed settings cause an error.